If one organisation already supplies 2 Leads of the MCP (Model Context Protocol) Governance Working Group, a third person from that organisation cannot be chosen as a Lead. The cap of 2 per organisation is checked whenever Leads are selected and must continue to hold across every term. The group's charter calls this constraint the org-diversity invariant.